A developer who wants Anthropic to hold the OAuth client credentials for a remote MCP server can do that by entering the client in the developer portal. Claude supports this form of OAuth 2.0, and it is also the consent-gated alternative to the machine-to-machine `client_credentials` grant, which Claude doesn't support. Among the authentication types for Claude connectors, this one is identified as `oauth_anthropic_creds`.